Two surprises can turn up when 1-hour and 5-minute prompt caching meet on the Claude API. A request sets `"ttl": "1h"`, reads a prefix cached earlier for 5 minutes, and what restarts is that entry's 5-minute lifetime. Another request hits a 5-minute entry, then misses at a later 1-hour `cache_control` block, and the hit is disregarded when the API locates the last cache hit. That location, up to which cache read tokens are charged, is position `A` in mixed-TTL billing.